**Q: When I build a civil element chart with `/claim-chart`, do I get a different chart for trial than for pleadings?**

No. In Step 5 of its civil element chart workflow, the `/claim-chart` skill in the Litigation Counsel plugin of Anthropic's claude-for-legal repository tells Claude to ask which phase the case is in. There are four choices: pre-filing or pleadings, discovery, motion for summary judgment (MSJ), and trial. The skill's own wording is "Same chart; different framing on the output." The element chart, which maps each element of a cause of action or defense to pin-cited evidence, stays as it is. What shifts is the question put to each row, such as plausibility at the pleadings phase or order of proof at trial.